**Q: How do I tag a Claude Code plugin so people can find it, and how many tags should I use?**

Tags go in the `keywords` field of `plugin.json`, an array of strings used for plugin discovery and categorization:

```json
{
  "keywords": ["testing", "automation", "ci-cd", "quality-assurance"]
}
```

The manifest reference in Anthropic's plugin-dev plugin recommends 5-10 keywords. It advises including functionality categories, technology names and common search terms, and avoiding duplication of the plugin name. It suggests four categories to consider: functionality (`testing`, `debugging`, `documentation`, `deployment`), technologies (`typescript`, `python`, `docker`, `aws`), workflows (`ci-cd`, `code-review`, `git-workflow`) and domains (`web-development`, `data-science`, `devops`).